**Q: What happens if I omit `"$defaults"` from managed-settings `autoMode` lists on Claude Desktop on 3P?**

It depends on the list. `"$defaults"` keeps the Auto mode classifier's built-in rules. In tasks and local Code sessions, Claude Code combines your lists with the `environment`, `allow`, and `soft_deny` lists that Claude Desktop sends, which start with `"$defaults"`.

- **`soft_deny`:** the built-in rules stay, because Claude Desktop's list restores them.
- **`hard_deny`:** your list can replace the built-in rules.
- **`allow` or `environment`:** if your list has entries but omits `"$defaults"`, the built-in entries aren't restored, though Claude Desktop's own entries still apply. Before Claude Desktop 6.6395.0, Claude Desktop's list restored the built-in `environment` entries.